Lena, a mobile developer, works fast in the Claude Code terminal. She presses `←` to send her session to the background and, in the same moment, fires off a `!` command to start a build. She expected the build to complete while she looked elsewhere, yet it was stopped.

This is the behavior that Claude Code 2.1.296 (October 9, 2026) introduced for the `←` key. A turn or `!` command started while the session moves to the background is stopped, whereas before that release it finished out of sight.

The change concerns work started during the move itself. Lena should avoid sending a prompt or a `!` command in the interval after pressing `←` while the session is still moving. If she does start one then, she should treat it as unfinished and run it again.